# Anatomy of a Plugins API error body

The Plugins API, available to Claude Enterprise organizations, adds a `details` object when one HTTP status has several causes that need different handling:

```json
{
  "type": "error",
  "error": {
    "type": "invalid_request_error",
    "message": "...",
    "details": {
      "error_code": "plugin_name_taken",
      "plugin_id": "plugin_01Hq3vX8kZcN2mB7pR4tY9wL"
    }
  },
  "request_id": "req_018EeWyXxfu5pfWkrYcMdjWG"
}
```

**`error_code`** names the cause. Each code belongs to one status:

| Code | Status |
| --- | --- |
| `cmek_key_disabled` | 400 |
| `cmek_key_network_blocked` | 400 |
| `plugin_name_taken` | 409 |
| `registration_pending` | 503 |
| `sandbox_egress_restricted` | 403 |
| `scan_failed` | 400 |
| `scan_pending` | 409 |
| `skill_name_taken` | 409 |
| `unsupported_charset` | 400 |

The set is open. A client that meets a new code falls back to whatever it does for that status.

**`plugin_id`** in the example identifies the plugin already holding the name in that marketplace. It says nothing about who made it, and that may be someone else. Get the plugin and read `created_by`, where `null` means no creator is recorded. Send versions there only if it is the plugin you set out to update. In any other case, including a missing `plugin_id`, upload under a different name.

**`skill_name`** accompanies `skill_name_taken`, raised when a library marketplace plugin contains a skill named like an organization skill. Either submit an upload or version without a skill of that name, or remove the organization skill in claude.ai.

The two scan codes show why the status is worth noting. `scan_pending` is a 409 that can be retried once the scan finishes. `scan_failed` is a 400 meaning the scan blocks the version from being served, and selecting a different version is one way forward.

Quote **`request_id`** when contacting support.